**`Unable to create '…/index.lock'` in a Claude Code sandboxed command**

`Unable to create '…/index.lock'` is a Git error that can occur under Claude Code's Bash sandboxing when Claude Code was started in a subfolder of a Git repository. From that starting point, the repository's `.git` folder can fall outside the writable folders, the places where sandboxed commands are able to write. Restart Claude Code at the root of the repository or worktree to fix it.